**Can a member switch off a skill the organization added?**

Yes. A member of a Claude Team or Enterprise organization may find a skill already active without having turned it on, and may toggle that particular skill off if they prefer not to use it. This on-by-default, user-adjustable behavior applies to owner-provisioned skills, meaning those an owner has distributed to the whole organization.